**Q: Is it true that Anthropic's compliance-check skill gives Brazil's LGPD a shorter response window than GDPR?**

A: Yes. According to the compliance-check skill in Anthropic's Legal Productivity Plugin, a data subject request under the LGPD, Brazil's regulation, needs a substantive response within 15 days, while the same table gives 30 days for GDPR. The skill lists only "Limited extensions" for the LGPD and shows the initial acknowledgment deadline as not specified. Fifteen days is the shortest substantive response period among the four regulations in that table. Because regulatory requirements change frequently, the skill says to verify current requirements with authoritative sources, and it does not provide legal advice.